**How do I remove an environment when Claude runs through Google Cloud?**

Hi all! Our team uses the Google Cloud (Anthropic managed) setup, and I can't work out the URL or the auth for deleting an environment. Could someone show a working request?

**Answer:** Send a `DELETE` to `claude.googleapis.com`, with your project, the `global` location and your workspace ID placed ahead of `invoke/v1/environments/...`. Authenticate with a bearer token printed by `gcloud`:

```bash
curl https://claude.googleapis.com/v1/projects/$ANTHROPIC_GOOGLE_CLOUD_PROJECT/locations/global/workspaces/$ANTHROPIC_GOOGLE_CLOUD_WORKSPACE_ID/invoke/v1/environments/$ENVIRONMENT_ID \
    -X DELETE \
    -H 'anthropic-version: 2026-10-21' \
    -H 'anthropic-beta: managed-agents-2026-04-01' \
    -H "Authorization: Bearer $(gcloud auth application-default print-access-token)"
```

Three variables need values: the project, the workspace ID and the environment ID. This is the beta Delete Environment endpoint, so the request carries the Managed Agents beta header alongside the `2026-10-21` version header.